# Decision guide: how to learn that a background session needs you

Claude Code's agent view (`claude agents`, research preview) offers several ways to notice a blocked background session. The right one depends on where your attention is.

**What "blocked" covers.** The Needs input state means Claude is waiting for something nobody but you can supply. That may be an answer to a question, a permission decision, a sandbox prompt to allow a network host, or an MCP server's request for input. An unattended session is also held there by a command that needs an attached terminal, for example `/install-github-app` or the `/mcp` settings list.

**If you are looking at agent view,** scan the icon at the start of each row. Yellow is Needs input. The other states are animated for Working, dimmed for Idle, green for Completed, red for Failed and grey for Stopped. Idle can be mistaken for blocked, but an idle session simply has nothing to do and is ready for another prompt.

**If agent view is open in another tab,** read the tab title. It says `2 awaiting input · claude agents` when two sessions are waiting, and only `claude agents` when none are.

**If you are in a different window,** rely on notifications, which Claude Code sends while agent view is open. They follow the `preferredNotifChannel` setting shared with the rest of Claude Code.

**If you want your own automation to react,** use the `Notification` hook. Agent view notifications fire it with a type of `agent_needs_input` or `agent_completed`.

**If a program must read state on demand,** have it run the following, and leave the files under `~/.claude/jobs/` alone:

```bash
claude agents --json
```